A backend engineer named Priya wrote a script to read her organization's activity from Anthropic, using an admin key her team created months ago. Her admin turned the feature on this morning, yet the old key still can't read anything from the feed.

The cause is the order of the steps. Anthropic's changelog says that only keys created after the Compliance API is on can read the Activity Feed. Priya's key predates the switch, so it doesn't qualify.

For an eligible standalone Claude API or Claude Platform on AWS organization, Anthropic gives this sequence. First, an admin turns on the Compliance API on the Compliance page in Claude Console. Then, on the Claude API, the admin creates a new Admin API key. Since the first step is already done, Priya's admin creates a fresh Admin API key, and she puts it in her script in place of the old one.